Connecting a Model Context Protocol (MCP) server to an enterprise identity system such as Okta or Entra needs no workarounds under the protocol's fifth spec release. The reason is that its authorization was brought into line with OAuth 2.0 and OIDC as they are deployed in production. The Claude changelog entry of July 28, 2026 lists this change as hardened authorization.